**Memo to finance: what our Claude Sonnet 5.5 line item could become**

Our product-description generator uses 30 million input tokens and 6 million output tokens a month on Claude Sonnet 5.5. The table holds those counts fixed and applies each model's base price per million tokens.

| Model | Input / output price | Monthly cost |
| :-- | :-- | :-- |
| Claude Fable 5.2 | $8 / $40 | $480 |
| Claude Opus 5.6 | $4 / $20 | $240 |
| Claude Sonnet 5.6 | $2 / $10 | $120 |
| Claude Sonnet 5.5 | $2 / $10 | $120 |
| Claude Haiku 5.5 | From $0.10 / $0.50 | From $6 |

The Claude Haiku 5.5 row uses a starting price, so $6 is a floor.

**Migration.** Claude Sonnet 5.5 is a legacy model, and the suggested destination is Claude Sonnet 5.6, the current Sonnet. Base price, the 1M context window and the 128K max output carry over unchanged. The reliable knowledge cutoff advances from June 2026 to October 2026, and the default for effort, the control for thinking depth, latency and cost, goes from `high` to `medium`.

**Batching.** The Batch API halves both input and output prices. Our Claude Sonnet 5.5 volume would cost $30 plus $30, or $60.

**Caching.** Please don't model prompt cache reads with one percentage. They cost 5% of base input on Claude Sonnet 5.5, Claude Sonnet 5.6, Claude Opus 5.5 and Claude Opus 5.6. The rate is 2.5% on Claude Fable 5.1, Claude Fable 5.2, Claude Mythos 5.1 and Claude Mythos 5.2. Other models follow the general 10% rate.